Slack and Google Drive (`gdrive`) are the two connectors that Claude for Legal ships with every plugin. The table of current connectors in CONNECTORS.md marks both as present in the default `.mcp.json` of all 12 plugins, while each of the other connectors in that table ships with between one and four plugins. For the authoritative list of a plugin's default connectors, the guide points to the `.mcp.json` in that plugin's directory.